**Raising effort for one hard turn**

*Want more effort on a tricky step mid-chat. Just change the top-level setting? Caching is on.*

Use per-message effort instead. Effort is a Claude API setting that trades capability against speed. The top-level value is a request setting, and changing a request setting partway through a conversation can restart the prompt cache, which means the earlier prefix may be reprocessed rather than read from the cache.

Per-message effort is the append-only form of the same adjustment: the change comes with what you add to the conversation, and the top-level configuration stays steady. An effort change is still a tradeoff that can affect answer quality and wait time, so check it on your eval as you would any other.